Borrowing a script from a friend seemed the quickest way for a developer at a concert-ticketing site to pull weekly spend. The script reads a key beginning `sk-ant-admin` from the environment. The ticketing site uses Claude Platform on AWS, and the developer is hunting for the equivalent secret to paste in.

That style of credential doesn't apply. On Claude Platform on AWS, Admin API keys don't work, and neither do OAuth tokens such as `org:admin`. Admin API requests, the ones that manage the organization, travel through Amazon's gateway and are signed with the user's AWS credentials.

The script's authentication has to be rewritten around AWS signing. For the usage and cost analytics endpoints (beta), the IAM actions `ListAccountUsage` and `ListAccountCost` authorize the calls. Each request covers only the workspaces in its endpoint's region.